**What unit has six decimal places?**

*An amount in our Claude Enterprise Analytics API cost data reads `"41280.000000"`. With all those zeros I'm guessing micro-dollars or something. And why is it in quotes?*

The unit is cents. Currency amounts in the Claude Enterprise Analytics API come back as decimal strings, which explains the quotes. Your value is 41,280 cents, or $412.80 USD. To convert, parse the string as a decimal and divide by 100, as in this Python example:

```python
from decimal import Decimal

cents = Decimal("41280.000000")
dollars = cents / 100
print(f"${dollars:.2f}")  # $412.80
```

Stay with a decimal type through the calculation. Binary floating-point parsing should be avoided for any value that might exceed several million dollars.